A nightly sync job in a childcare-center newsletter tool pushes every customer to each connected service and counts on the customer number to prevent duplicates. Pointing that job at the Claude API's user profiles would cause trouble. A user profile is a record in the developer's own organization that stands for a customer. Linked billing, part of the Claude Platform OAuth beta, needs one profile for each Claude organization that will link. It's created with a name and the developer's own customer ID, sent as `reference_id` inside `external_user_details`. Creation doesn't deduplicate: every create request makes a new profile, even when the `reference_id` repeats, so the job would add another profile each night. Create the profile once, save its ID on the center's record, and skip centers that have one. A profile that already exists can be linked as it is, unless it's archived.